If a subagent has two tool calls awaiting the client and its thread is interrupted, both calls get a result, and both results are errors. Claude Managed Agents (beta) writes them when `user.interrupt` reaches a child thread in the `requires_action` state, a rule that excludes workflow run threads because those follow their own. A client scanning that thread's tool results can recognize the case by the exact wording `"Tool execution was interrupted before completion. Please retry."`